**Question (chatty):** So I've got an `approvals` table that gates deploys, which feels solid! I was thinking of adding a `record_approval` tool so Claude can insert the row once it sees the sign-off. We run async tools on the Claude Messages API. Good shortcut?

**Answer:** Skip that tool. With async tools, a slow call is first answered with `status: "running"` and its result comes later, and your table is what stops a risky call in the meantime. Fill it from the approver or the checking system itself, for example when the reviewer signs off or when the test system reports to your backend. Two sources are ruled out: anything that Claude sends, and text that a tool passes on. A row inserted on Claude's say-so falls under the first.